When List User Activity rows (`GET /v1/organizations/analytics/users`) are rolled up per RBAC group with `group_by[]=rbac_group_id`, each row reports how many different active users it stands for. Over a multi-day window that figure is calculated afresh for the whole window, so a member active on five of the days counts once and the result is exact. The field is `distinct_user_count`, and ordinary per-user rows leave it null. Claude Enterprise organizations reach this Claude API endpoint with an API key holding the `read:analytics` scope.